A graduate student writing about workplace software wondered why a messaging company would pick one language model provider for making sense of everyday chatter. For Slack, Anthropic's customer case study states the reason: Slack selected Claude for its capability in human-like understanding and nuanced conversation analysis. The scale matters too. Billions of messages and files flow through the Slack platform daily, and this material is unstructured data, meaning loose conversation and documents. The case study says Claude models are equipped to process that volume and turn it into knowledge that is accessible and actionable. In her paper, the student attributed both points to Anthropic's case study: the reason for the selection, and the claim about handling Slack's daily billions of messages and files.